**`systemMessage` and `continue` in Claude Agent SDK hook output**

`systemMessage` and `continue` are top-level fields of the object that a Claude Agent SDK hook callback returns, accepted on every event. `systemMessage` shows the user a message. `continue`, written `continue_` in Python, ends the current turn when set to `false`. Acceptance does not guarantee the same effect everywhere, because some events discard these fields or deliver them elsewhere.

```python
async def end_turn(input_data, tool_use_id, context):
    return {"systemMessage": "Stopping here.", "continue_": False}
```